For doctoral students and postdocs who are using AI to move their research forward, Anthropic's Claude campus program offers a role that includes engaging with Anthropic scientists on workshops and research. Participants join speaker events with the company's math and science teams, organize Claude for Science workshops, and head a community of AI-native PhD scientists and postdocs on campus. The position they apply for is leading Claude Science workshops.